Everyone on a hotel group's guest-messaging project can sign in to the agent server except the operations director, who has been added to a long list of committees, distribution lists, and project teams. She gets `403`, and the log says `token holds no role`.

The company uses Microsoft Entra ID for single sign-on to its self-hosted Claude Managed Agents server. Entra ID drops the `groups` claim from a token when the person belongs to many groups. With no groups to compare, none of the `roles` entries match her.

Either of two changes prevents it. Entra ID can be configured to emit only the groups assigned to the application. Alternatively, the team assigns app roles to people in Entra ID and adds this to the issuer entry under `auth.issuers`:

```yaml
groups_claim: roles
```

With that setting, the server reads app roles from the token in place of groups.